**Replacing the GitHub token on an existing Managed Agents session**

A new GitHub token can be given to a repository that is already mounted on a Claude Managed Agents session. Because the mount is a session resource, the rotation is an update to that resource. In the Java SDK's beta API, prepare parameters with the session ID and the replacement token, then send them along with the repository's resource ID (`repoResourceId` below) to `client.beta().sessions().resources().update(...)`.

```java
var params = ResourceUpdateParams.builder()
    .sessionId(session.id())
    .authorizationToken("ghp_your_new_github_token")
    .build();

client.beta().sessions().resources().update(repoResourceId, params);
```